"IT and admins" is the department, and "API" the account type, under which Anthropic's Claude changelog filed a December 16, 2026 permissions change. That change took away the ability of Console API keys to add, change or delete telemetry destinations and left them able only to view and test those destinations. A reader looking through the changelog by those two labels would find it under the title "Console API keys can now only view and test telemetry destinations".